A cost analyst at a fintech startup has three rate rows for one upstream in her Claude apps gateway: one for a built-in model ID, one for an alias developers type, and one for an inference-profile ARN the gateway sends to Amazon Bedrock. A single request can fit all three, and she needs to know which price it gets.

When several `pricing.overrides` rows in `gateway.yaml` match a request, the gateway's spend meter picks the most specific one, in this order:

1. The row whose `model` is the exact string sent upstream
2. The row matching the exact ID the client sent
3. The row naming the built-in model

In her setup, the ARN row wins when that ARN is the string sent upstream. The alias row comes next, and the built-in row serves as the fallback.